Name, input, signal: these three arguments reach both functions that a developer supplies to the Claude Managed Agents (beta) reference custom tool loop in TypeScript. The last one is an `AbortSignal`, and when it aborts, the function is expected to end its work, whether that is a running tool or a waiting approval prompt. The functions are `callTool` and `approvedByUser`. The loop's confirmation step shows the pattern:

```typescript
async function confirm(call: ToolCall, signal: AbortSignal) {
  const approved = await approvedByUser(call.name, call.input, signal);
  await send(
    {
      type: "user.tool_confirmation",
      tool_use_id: call.id,
      result: approved ? "allow" : "deny"
    },
    signal
  );
}
```